One veterinary clinic shows up under three different Anthropic IDs in the logs of a scheduling product. The cause turns out to be the web server, the reminder worker and the report job, each registering the clinic for itself.

On the Claude API, a user profile represents one end customer, and `POST /v1/user_profiles` isn't idempotent: every call makes a new profile, even with a matching `reference_id`. The fix is to create it once, save the returned `id` on the clinic's customer record, and let all three services read it from there.

The create call returns an object whose `type` is `"user_profile"` and whose `id` starts with `uprof_`, such as `uprof_011CZkZCu8hGbp5mYRQgUmz9`. It also holds `name`, `access_type`, `external_user_details`, `metadata`, `programs`, `enforcement_status` (for example `"unrestricted"`), `enforcement_actions`, `created_at` and `updated_at`.